On the eve of each sale, an auction house revises lot descriptions in its Word catalogue. The developer who hands this job to Claude has a validation script and a packing script, and she needs to decide what order they run in and what counts as finished.

Anthropic's example DOCX editing Skill lays out the sequence. It is an Agent Skill with code: instructions in `SKILL.md` that have Claude run scripts.

```markdown
## Document editing process

1. Make your edits to `word/document.xml`
2. **Validate immediately**: `python ooxml/scripts/validate.py unpacked_dir/`
3. If validation fails:
   - Review the error message carefully
   - Fix the issues in the XML
   - Run validation again
4. **Only proceed when validation passes**
5. Rebuild: `python ooxml/scripts/pack.py unpacked_dir/ output.docx`
6. Test the output document
```

The lot text changes in `word/document.xml`, and `validate.py` checks the unpacked directory. `pack.py` turns that directory into `output.docx` only after a passing result. Rebuilding is not the end of the job, because testing the finished catalogue is the last step.